`claude-md-and-agents-md` is the value of Claude Code's **Project instructions** setting that makes Claude read `CLAUDE.md` and `AGENTS.md` files together. The order is fixed per directory: that directory's `CLAUDE.md` files come first, and its `AGENTS.md` follows them. Claude Code skips any `AGENTS.md` it has already loaded, so a file that a `CLAUDE.md` imports or symlinks to isn't read twice. The setting appears in `/config` in v2.1.277 and later.